PDF documents and plain text files can reach Claude in one of two chunked forms when a developer wants cited answers. Either the API splits the files into sentences automatically, or the user supplies chunks of their own. In the automatic case, the sentence chunks go to the model along with the query and any context the user provided. This processing happens when Anthropic's Citations feature, announced June 23, 2025, is enabled.